Pacific Community Ventures (PCV), a Bay Area community lender, wants to give small business owners a feedback loop, provided with their consent and their workers' consent. CEO and President Bulbul Gupta said in June 2026 that once PCV knows what is and isn't working, it shapes the ecosystem that shows up for those owners, using research-driven insights. She listed that ecosystem as capital providers, technical assistance providers, policy makers and other funders.